**Two lifecycle rules on the EFS bucket have an empty filter. Typo?**

Not a typo: `filter {}` makes a rule apply across the whole bucket. Of the eleven lifecycle rules in Claude Platform's Terraform for an Enterprise Frontier Safeguards (EFS) S3 bucket, two work that way. `anthropic-abort-incomplete-multipart` aborts multipart uploads 7 days after they start, and `anthropic-expire-delete-markers` sets `expired_object_delete_marker = true`. The other nine each target a prefix.

Leave all eleven exactly as written. If a required rule goes missing, or an extra expiry rule appears, the bucket fails "Test setup" in the Claude Console or one of the later checks.